Sixty seconds before a user's stored expiry time is the point at which a proactive refresh becomes due for a Zoom Team Chat API token. Written as a check, the rule is `now >= expires_at - 60s`, where `expires_at` is the saved absolute timestamp. The alternative is reactive: let an API call fail with token expiry and refresh then, an approach labelled "just-in-time". Both options come from the Team Chat token management example in the partner-built Zoom plugin for Claude, found in the anthropics/knowledge-work-plugins GitHub repository.